**Where the 720 attack attempts came from**

Seventy-two scenarios run 10 times each make up the 720 attempts cited in Anthropic's prompt injection results for Claude Code. The scenarios were indirect prompt injections held out from Anthropic, with stakes such as credential phishing, financial fraud, or exfiltration of sensitive data, all irreversible if they happened outside testing. Models were run in Claude Code and Codex, using the newest public versions available on July 17, 2026. Anthropic commissioned the work from an outside evaluator, Trajectory Labs.